E-commerce/Retail is a model type with its own special considerations in Task 2 (Financial Modeling) of the initiating-coverage skill, part of Anthropic's GitHub repository anthropics/financial-services. Five items are listed: revenue by product category and channel, store count and comp (comparable) store growth if applicable, inventory turns and working capital, fulfillment costs, and customer acquisition.